An integration that starts a Zoom Contact Center engagement, updates one or controls its recording is calling APIs that the Zoom plugin's classic OAuth scopes reference (in anthropics/knowledge-work-plugins) associates with `contact_center_engagement:write:admin`. Checking on a recording is mapped separately from controlling it: polling an engagement recording's status, along with getting an engagement's survey, belongs to the read counterpart, `contact_center_engagement:read:admin`.